Dmitri maintains automation for an engineering firm whose workstations have high-resolution monitors. He needs to capture just one corner of the screen, and he is unsure whether the numbers describing that rectangle refer to the monitor's own pixels or to the picture of the whole screen.

The Claude API beta Messages reference answers this under the computer toolset's `zoom` tool, which takes a screenshot of a rectangular region. Its input type, `BetaComputerZoomInput`, has a `region` field: an array of exactly 4 numbers in the order (x0, y0, x1, y1). Those coordinates are in the full-screenshot space, not physical display pixels.

```json
{ "region": [800, 0, 1200, 300] }
```

Dmitri's code therefore interprets the four values against the full screenshot. An array with three or five numbers falls outside the schema, which sets both `minItems` and `maxItems` to 4.